**A tour of the openshell-policy directory**

`managed-agents/self-hosted-sandboxes/openshell-policy` in Anthropic's claude-quickstarts repository is a reference for limiting the network access of Claude Managed Agents sessions in NVIDIA OpenShell sandboxes. Its files sort into policy, settings, code, image and tests.

```
policy/base.yaml
policy/profiles/<p>/ceiling.yaml
policy/profiles/<p>/policy.yaml
policy/profiles/<p>/task.md
policy/signers.yaml
agentpolicy.yaml
src/agentpolicy/
sandbox/
tests/
```

**Policy.** `base.yaml` carries what all sandboxes need. It is `../openshell/policy.yaml` with the API's host and port turned into placeholders, and a test keeps both files at the same grants. Every kind of agent gets a profile folder, in which `ceiling.yaml` is the person-owned, signed maximum of network access and `policy.yaml` is the set of starting grants. `signers.yaml` names the public keys trusted to sign a ceiling.

**Settings.** `agentpolicy.yaml` sets the review mode, the breaker that stops a session after rejected proposals, what each profile admits, and the API address that sandboxes reach.

**Code.** `src/agentpolicy/` implements prepare, grow, promote, shrink and stop. It also contains the environment map, the audit collector, the clients for the prover and the gateway, and the Claude reviewer.

**Image.** `sandbox/` builds on the `../openshell` image and adds OpenShell's policy advisor guide, `openshell-skills/` (Apache-2.0). The guide tells the agent how to propose a rule.

**Tests.** The suite in `tests/` substitutes a stand-in for the prover while executing the actual `../openshell/on-work.sh` against a stub `openshell`. The real `openshell-prover` is used by `test_real_prover.py`, which feeds it the shipped base and the demo ceiling when the prover is on `PATH`. In CI it is.